**Q: If I flip on Claude Code in the Products step of the Claude for Government setup wizard, is that enough for my members to sign in to it?**

It is, with one exception. The **Products** step of the Claude for Government organization setup wizard has switches for the Claude products your members sign in to, such as Claude Desktop, Claude Code, and Claude for Microsoft 365. Turning a product on allows your members to sign in to that application, unless your tenant administrator has turned it off for the whole tenant. In that case, your organization's switch doesn't grant access, because the tenant-wide setting takes precedence.